With AWS credentials in your environment, you can look up a Claude user profile (`uprof_...`) by having curl sign the request through `--aws-sigv4` and `--user`:

```bash
curl https://aws-external-anthropic.$AWS_REGION.api.aws/v1/user_profiles/$USER_PROFILE_ID \
    -H 'anthropic-version: 2026-10-21' \
    --aws-sigv4 "aws:amz:$AWS_REGION:aws-external-anthropic" \
    --user "$AWS_ACCESS_KEY_ID:$AWS_SECRET_ACCESS_KEY" \
    -H "x-amz-security-token: $AWS_SESSION_TOKEN" \
    -H "anthropic-workspace-id: $ANTHROPIC_AWS_WORKSPACE_ID"
```

The region appears in both the hostname and the signing string, and the session token and workspace ID go in headers. This is how the Get User Profile endpoint is called on Claude Platform on AWS.